**A `404` from the Claude Code Managed Settings API**

When a call such as `POST /v1/organizations/claude_code/managed_settings/configuration` comes back with `404`, there are two access conditions to check. The organization may not be enabled for the beta: the Claude Code Managed Settings API is still in beta, and only Claude Enterprise organizations can use it. The other possibility is a missing beta header. Each request, without exception, has to send `anthropic-beta` with the value `ce-claude-code-managed-settings-2026-10-06`.